**Q: Our nodes are in 10/8, which the sandbox egress policy excludes. So a Claude Managed Agents sandbox pod can't talk to ports on the nodes, correct?**

That conclusion doesn't hold. The network policies installed by the `cma-sandboxes` Helm chart do not govern traffic from a sandbox pod to the cluster's own nodes, and there are two reasons. Kubernetes always allows traffic between a pod and the node it runs on. In addition, most policy engines do not apply address-range rules to cluster nodes, so an excluded range such as 10/8 cannot be counted on to cover them.

The ports a node listens on must be closed on the nodes themselves, and that work belongs to you as the cluster's operator.